`outputConfig.taskBudget.remaining` in Java and PHP, `OutputConfig.TaskBudget.Remaining` in C# and Go, and `output_config.task_budget.remaining` in the other SDKs name a task budget field that conflicts with on-demand compaction (beta `compact-2026-09-04`) on the Claude SDK tool runner. The runner forwards a task budget unchanged when it builds the compaction request, and that request returns a 400 error if `remaining` is set. Leave the field unset on any runner that will be asked to summarize its conversation.